The button on the Claude page in the Google Cloud console signals the state of your Anthropic organization in Claude Models on Google Cloud (Anthropic managed). **Open Claude Console** means that the organization is active. Clicking it triggers an IAM access check by Google Cloud and a redirect to `platform.claude.com`, where you're signed in to the new organization. **Finish Setup** means that the organization exists but setup is incomplete, and an administrator has to finish the organization details form.